**Our web fetch tool definition has `citations` and `cache_control` set. Where do those go on a Claude Managed Agents agent?**

They have no place there. Three fields from the Messages API web search and web fetch tools are not available in Claude Managed Agents (beta): `citations`, `cache_control` and `max_uses`. Leave them out when you migrate.

Four other fields do carry over under the same names: `allowed_domains`, `blocked_domains`, `max_content_tokens` and `user_location`. What changes for them is location. Instead of attaching them to every request, you set them once on the `web_search` and `web_fetch` entries of the agent toolset's `configs` array.